Noor is the only marketer at a skincare startup. Her director wants to know which products earn clicks in Google Shopping results and how the latest email and text campaigns performed.

Two skills in the Windsor.ai for E-commerce plugin for Claude divide the request. The `google-merchant-center` skill analyzes and updates Google Merchant Center products through Windsor.ai. It covers the product feed and Shopping results such as clicks, impressions and CTR (click-through rate) by product, which answers the first half.

For the second half, the `klaviyo` skill analyzes Klaviyo email and SMS performance and manages flows. Its coverage includes campaigns, flows, lists and metrics such as opens, clicks, conversions and revenue. Both skills go beyond analysis, as one updates Merchant Center products and the other manages Klaviyo flows.